`Using agent ... (from ...)` is a line that the Linear × Claude Managed Agents bridge prints at startup, showing where its agent ID came from. Check it when the agent answers with an old prompt or model. `from CLAUDE_AGENT_ID` means there is no `claude-lock.json` entry and an ID from `.env` is in use, as an older setup of the bridge wrote IDs there. Run `ant apply agents environments` in the bridge's directory, or delete the stale lines. A leftover `.env.local` from the bridge's cookbook version causes the same symptom, because Bun loads it over `.env`; delete it.